**Decision guide: is tres-upload-tx-header-validation the right TRES skill for this CSV?**

The TRES Finance plugin for Claude Code (tres-finance-plugin, in the anthropics/claude-plugins-community repository on GitHub) contains several skills that deal with CSV files. One of them, tres-upload-tx-header-validation, holds the exact column header names that the TRES Finance bulk transaction CSV upload requires. These questions settle whether it applies.

**Is the file a TRES manual transaction or sub-transaction upload?** If so, and the work is building, fixing or validating its header row, this skill fits. It is especially intended for the moment after an upload has failed with "Missing required column(s): ...".

**Does the request sound like one of its trigger phrases?** The skill's description lists "fix my CSV headers", "bulk transaction upload failed", "missing required columns", "validate TRES upload CSV" and "transaction CSV template headers" among them.

**Is the question about the values in the rows, or about how the upload is carried out?** Then the skill does not help. It deals only with the header naming convention and covers neither row values nor the upload workflow.

**Is the file a contacts import CSV?** The skill says not to trigger it, and names tres-import-contacts as the skill to use.

**Is the file a wallet upload CSV?** The skill again says not to trigger it, and points to tres-wallets-upload.

**Is it general CSV parsing with no connection to bulk transaction upload headers?** The skill excludes that case as well.